**Am I right that a custom UI on the Zoom Meeting SDK for Android is more fragile across SDK updates than the default one?**

Yes, according to the Zoom plugin for Claude in the anthropics/knowledge-work-plugins repository. Its Meeting SDK skill includes an Android versioning and compatibility reference, which says that custom UI flows carry a higher break risk than the default UI when the SDK is updated. For that reason it advises validating custom UI flows after each SDK update. The same reference pairs this check with two other practices: pinning the exact SDK artifact version in Gradle, and tracking enum and interface additions between releases.